An online tutoring marketplace is planning two Claude agents. One helps support staff work out what a tutor is owed and must never move funds. The other exists to issue weekly payouts. The developer planned to give both the same tools and prompt.

Anthropic's "Payments, account numbers, and financial records" system prompt block is set up differently for each.

- **The support agent, which must never pay,** keeps the full block. It gets a tool that requests or queues a payment for a person to release, and no tool that can move money.
- **The payout agent, which is meant to send payments,** gets the block without the two sentences starting `Never initiate` and `Prepare the payment request`. A person approves each payment call instead.

Everything else is copied word for word. The block guides Claude without enforcing anything, so tool access and human approval supply the actual control.